Two problems can affect an old MCP tunnel in Claude Enterprise while it waits to be replaced: a leak and an expiry. If a token or key for a tunnel showing "This is a beta tunnel" leaks, use the response steps written for research preview tunnels. The expiry concerns the server certificate, which lasts 90 days. Guarding against it means verifying that certificate renewal is running, whether the install is on Helm or Docker Compose.